**Q: If I delete a memory, its history goes with it, right?**

It doesn't. In the Claude API's beta memory stores, memory versions (the entries recording each change to a memory and who made it) are owned by the memory store, not by the individual memory. Deleting the memory leaves its versions in place.

How long they last is governed by the version retention period: each version is kept for at least that long, counted from when it was written. The exception is deleting the memory store itself, in which case that minimum no longer applies. So a deleted memory's history outlives it, but you shouldn't count on it outliving a deleted store.